**Our old integration calls `/iq/deals` in Zoom Revenue Accelerator. I believe those endpoints are all deprecated and each has a newer equivalent. Is that correct?**

That is correct. The Deals tag of the Zoom Revenue Accelerator API has 8 operations, as listed in the Zoom plugin's reference in anthropics/knowledge-work-plugins. Four are current and live under `/zra/deals`. The other four match them under `/iq/deals` and are marked Deprecated.

The deprecated operation IDs are `listDealsDeprecated` (list deals), `getDealInfoDeprecated` (get deal information), `getDealActivitiesDeprecated` (get deal activities) and `DeleteActivityFromTheDealDeprecated` (delete activity from the deal). Each current counterpart keeps the same method and the same path after the prefix, so `GET /iq/deals/{dealId}` corresponds to `GET /zra/deals/{dealId}`.